**Q: I'm in finance and want to use Claude Code's per-Project usage numbers for cost tracking. Anthropic verifies that the work really belongs to the Project it's filed under, correct?**

No. Claude Code usage by claude.ai Project is self-reported. Developers can choose the Project their usage is reported under, and Anthropic doesn't check that their work belongs to it.

Access matters too. If Claude Code sends a Project that the person can't open in claude.ai, their usage might be reported with no Project at all. Developers can catch this in an interactive session: the startup line names the Project, and a UUID there should match the address of a Project they can open. Reporting usage by Project requires a Claude Enterprise plan and eligibility for Project tags.